A batch action in Claude computer use (`computer_toolset_20260801`), meaning several `tool_use` blocks in one response, must be executed sequentially in the order the blocks appear in `content`. If one block fails, the application does not run the rest. The rule exists because later steps usually rely on earlier ones: a `type` call enters its text into whatever the preceding click focused.